An online bookstore wants its review-moderation pods on Azure Kubernetes Service (AKS) to reach Claude through Microsoft Entra ID. The platform engineer has blocked out an afternoon to install, by hand, the component that injects identity settings into pods.

On AKS that work is unnecessary. Entra Workload Identity, the Entra-mediated route to the Claude API for AKS pods, is enabled with one command, which also installs the `azure-workload-identity` mutating webhook. Manual deployment of the webhook is only for non-AKS clusters.

```bash
az aks update \
  --resource-group <RESOURCE_GROUP> \
  --name <CLUSTER_NAME> \
  --enable-oidc-issuer \
  --enable-workload-identity

AKS_OIDC_ISSUER=$(az aks show \
  --resource-group <RESOURCE_GROUP> \
  --name <CLUSTER_NAME> \
  --query oidcIssuerProfile.issuerUrl -o tsv)
```

The second command captures the cluster's OpenID Connect (OIDC) issuer URL. The engineer needs it later for the federated credential, which makes a managed identity trust that issuer for a specific Kubernetes service account.